A model gateway token that is valid for only 60 seconds is refused by a self-hosted Claude Managed Agents server using the `oauth_exchange` credential supplier with default settings. The cause is the renewal margin, which defaults to `90s`. The server drops a cached token that far ahead of expiry, fetches a replacement for the next model call, and won't accept a token whose validity is shorter than the margin. Under `inference.provider: gateway`, set the margin below your tokens' lifetime with `inference.credentials.renew_before`.